Calling `client.Beta.Agents.Create` every time a job runs is the wrong shape for Claude Managed Agents (beta), because an agent outlives the call that made it. Split the C# program in two. The setup part runs once, creates the agent and the environment, and saves both IDs. The per-job part only starts sessions, passing the saved values as `Agent` and `EnvironmentID`. Creating these resources in code is the fallback; the recommended route is version-controlled files synced with `ant apply`. Either way the rule is the same: create once, reference by ID.